Desktop Steward, a plugin in the Claude marketplace, is described in its listing as letting Claude work with a user's files "safely" through the Desktop Steward app on the user's computer. The listing makes two specific claims on this point in one sentence: "Asks before anything risky, every change can be undone." The first is a promise to ask before risky actions, and the second is a promise that changes are reversible.